Model prompts, responses, and tool inputs and outputs appear in the spans that Anthropic exports to an OpenTelemetry destination when that destination uses the `content` mode. The only other mode is `metadata_only`, which a new destination gets by default and which an update also selects by sending `null`. In the Anthropic Terraform provider, the choice between the two is made with `content_mode`, inside the `traces` attribute of the `anthropic_telemetry_destination` resource.

```terraform
traces = { content_mode = "metadata_only" }
```